A team lead is issuing a Sentry credential for a reporting job and has to decide which permissions to give it. The Sentry API reference in the sentry-api skill of Anthropic's claude-tag-plugins repository notes that organization auth tokens can be scoped to specific permission sets, so the token doesn't need to carry every permission. It names these as common scopes:

```
org:read
project:read
project:write
event:read
event:write
member:read
alerts:read
alerts:write
```

Projects, events and alerts each appear with both a read and a write scope, while the organization and members appear in this list with a read scope only. The reference calls these the common scopes rather than a complete list. Requests then send the token as `Authorization: Bearer ${SENTRY_TOKEN}`.